Pointing the MCP server at the tunnel issuer is the last step in moving backend OAuth traffic onto a Claude Platform MCP tunnel (research preview). The server should describe itself as `"resource": "https://mcp.<tunnel-domain>"` and reference the tunnel hostname with `"authorization_servers": ["https://auth.<tunnel-domain>"]`, where `<tunnel-domain>` is the domain assigned to your tunnel. These two fields make up the response that the MCP server returns at `/.well-known/oauth-protected-resource`.